Four items go to your admin after you've used the AWS CLI to request access for offering customers zero data retention (ZDR) on Amazon Bedrock. Three are context: which AWS account ID is involved, which Anthropic organization to sign in to, and how to link the account and accept the terms. The fourth is secret and usable for one hour, a Verification Portal URL built from the application token in the CLI response: `https://portal.anthropic.com/partner-login/aws#applicationToken=<application token>`. Replace the placeholder with your token before sending it.